Two responses from a restaurant's supply-ordering agent each contain a request for a stronger model's guidance with no answer attached, yet they end with different stop reasons. The developer needs to know how to continue each one.

Both are defined behavior for the advisor tool, a Claude API beta (header `advisor-tool-2026-03-01`) where an executor model consults an advisor model server-side through a `server_tool_use` block. When that call is left pending, the stop reason depends on client tools, meaning the ones your code runs:

| Same turn contains | `stop_reason` | When the advisor runs |
| --- | --- | --- |
| No client `tool_use` block awaiting your result | `"pause_turn"` | On resumption |
| A call to one of your tools | `"tool_use"` | At the start of your next request, after you send the `tool_result` blocks |

In the first case the response holds a `server_tool_use` block without a result. In the second, the developer runs the requested stock lookup and returns its output.